Who manages the message history affects how much preparation a move to Claude Sonnet 5.6 needs. A team that leaves history to a product like the Claude Agent SDK might find no work to do. Otherwise, the developer should search the Messages API code for places that modify earlier turns and substitute another approach for each, given that instructions and tools can be updated without editing. Sonnet 5.6 by default rejects a replayed thinking block whose preceding content was modified, so the goal of this audit is append-only conversations.